# Self-test: why is the Python preview loop written that way?

Each question concerns event deltas (live, best-effort previews of reply text) in Claude Managed Agents, a beta feature under the header `managed-agents-2026-04-01`, as used from the Python SDK. `previews` is a dictionary from event ID to the text snapshot built so far.

**1. Where does the prompt get sent?**
Within the `with` block of a stream that is already connected:

```python
with client.beta.sessions.events.stream(
    session.id, event_deltas=["agent.message"]
) as stream:
    client.beta.sessions.events.send(
        session.id,
        events=[{"type": "user.message",
                 "content": [{"type": "text", "text": "Name the main module."}]}],
    )
    for event in stream:
        match event.type:
            case "session.status_idle":
                break
```

Deltas reach only an open, opted-in connection, and missed ones cannot be requested again. After sending, the loop routes events by matching on `event.type`.

**2. Two helper calls look almost alike. Which handles which event?**

```python
accumulate_managed_agents_event(previews.get(event.event_id), event)
accumulate_managed_agents_event(previews.pop(event.id, None), event)
```

The first applies an `event_delta`. The second applies the buffered `agent.message`, the complete and authoritative record.

**3. What does `pop` achieve that `get` would not?**
It removes the entry, closing the preview at the moment the final message replaces it.

**4. Why does one call say `event.event_id` and the other `event.id`?**
A delta has no `id` of its own and points at the event it extends through `event_id`. The buffered message holds that value in `id`. An `event_start` nests it one level down, at `event.event.id`.

**5. How is displayable text read from either result?**
With `"".join(block.text for block in preview.content)`, where `preview` is the value that the helper returned.